Normally a Claude user's next conversation begins on whichever model they used most recently. An Enterprise organization that wants each new conversation reset to its default model and effort can override that, provided it has picked a model through "Choose a specific model"; the recommended default doesn't support it. The switch, located under Default model and confirmed with "Save," is named "Always start with the default model and effort level."